Yesterday a developer of a real-estate listing writer ran `ant auth login --profile work`. Today his plain `ant` commands show the work workspace's resources, though he expected his usual ones.

In `ant`, the Claude API's command-line tool, a profile is a named sign-in with its own organization and workspace, and one profile is active. It starts out as `default`. When a sign-in names a profile, through the `--profile` flag or the `ANTHROPIC_PROFILE` variable, that profile becomes the active one. Every command that doesn't name a profile falls back to the active profile, and this holds for `ant auth login` too.

He can confirm the cause and reverse it:

```bash
# The active profile has an asterisk
ant profile list

# Return to default
ant profile activate default
```

After that, commands without a profile name use `default` again.